**Q: Which nf-core/rnaseq version does Anthropic's Bio-Research plugin document, and can I just bump it to a newer one?**

The nextflow-development skill in the Bio-Research plugin, part of Anthropic's knowledge-work-plugins repository on GitHub, has a reference page for the nf-core/rnaseq pipeline that is pinned to version 3.22.2. Its run commands carry that pin as `-r 3.22.2`.

Moving to a newer version takes two steps, according to the page. First, check the pipeline's releases page at https://github.com/nf-core/rnaseq/releases for breaking changes. Second, update the version number in the commands. The official documentation that the page links is also version-specific: https://nf-co.re/rnaseq/3.22.2/.